Stitching separately generated clips into `final.mp4` need not degrade them, because the streams can be copied and muxed together as they are. First the clip names go into a list file:

```bash
printf "file 'seg1.mp4'\nfile 'seg2.mp4'\n" > /tmp/concat.txt
```

That list is then passed to ffmpeg:

```bash
ffmpeg -y -f concat -safe 0 -i /tmp/concat.txt -c copy final.mp4
```

This mux-only, lossless join through ffmpeg's concat demuxer is step 4 of the multi-segment video recipe in the QuickDesign CLI skill for Claude.